The Code Modernization Playbook, published by Anthropic, has specific advice for teams whose legacy systems lack existing tests. Such teams should identify their critical modules and then work with domain experts to build test suites using AI assistance, and they should do so before attempting any migration. For the expert role, Anthropic recommends a professional services partner. The playbook adds that Claude Code, Anthropic's agentic coding tool, can accelerate test creation by analyzing existing code to understand expected behaviors and edge cases.